Sofia, a support team lead, has given notice and wants her Claude Academy record sent to her private email before her work login is shut off. Academy has no transfer option today, because learning is attached to a Claude account rather than to an email address. The outcome depends on where her history lives. Anything on her personal Claude account stays with her through the job change. Anything on a company-managed account that she's losing access to can't be moved, since merging accounts across different emails isn't supported. One thing does survive either way: completion badges she has already shared can still be verified at their public links.